**ONLYOFFICE Developer Tools: an overview**

ONLYOFFICE Developer Tools is a plugin in the Claude marketplace. It supplies agent skills for building integrations with ONLYOFFICE developer SDKs and tools. For the set of skills that the plugin currently ships, the listing points readers to the plugin's README.

The marketplace listing itself shows eight skills, which can be sorted by the ONLYOFFICE product they address.

Three concern ONLYOFFICE Apps or its UI kit. ONLYOFFICE Apps is the product formerly named DocSpace.

- `apps-embed-sdk` handles embedding ONLYOFFICE Apps into web apps through the Embed SDK, whose package is `@onlyoffice/docspace-sdk-js`. A file manager, a document editor and a viewer are among the things it helps embed.
- `apps-plugin-sdk` is for ONLYOFFICE Apps plugins made with the Plugins SDK. It builds, audits and explains them, and it applies whenever someone wants to create, scaffold, extend or change one.
- `apps-ui-kit` builds React 19 screens in a developer's own web app with the ONLYOFFICE UI kit, `@onlyoffice/apps-ui-kit`. Its range includes forms, dialogs, side panels, lists, empty states, toasts, theming and translations.

Another three carry the `doceditor` name: `doceditor`, `doceditor-integration` and `doceditor-plugins`. The remaining two are `web-builder` and `web-converter`, which each give guidance for calling an ONLYOFFICE Docs API.